Retrying a rejected attempt to create a Claude Managed Agents session with opening events means sending the full list again. Take a list of five `user.message` events in which the fourth breaks a content rule: the platform does not create a session holding the other four, so there is nothing to add a corrected message to. The developer fixes the fourth event and repeats the create request with all five. This follows from the all-or-nothing validation applied to `initial_events`.